**Questions that have nothing to do with the open tab**

Lucía writes technical documentation and usually keeps a notes file open while she asks Claude about other parts of the repository. The path of that notes file goes along with her messages. Her workaround is to close the tab before each question.

The Claude Code VS Code extension does this through `claudeCode.attachOpenFile`, which defaults to `true` and adds the path of the file open in the editor to your messages. The setting needs extension v2.1.271 or later.

Lucía can keep her notes open by searching VS Code's settings for `claudeCode.attachOpenFile` and turning it off. The path does not disappear in every case: with the setting off, it is added only along with text she selects. So when she highlights a paragraph to ask about it, the file's path still travels with the selection.